**Q: Rates missing in Claude for Manufacturing's quote-build skill. What do I still get, and how do I unblock it?**

You still get everything the rates do not touch: material at the price actually paid on a named purchase order with its date, the setup amortization structure at each quantity (how setup spreads across units) with dollar values blocked, outside processing and tooling where sourced, and the delivery date check against shop load.

The skill has Claude name each missing rate, the lines it blocks, and both ways to set it. One is to say "update our labour rate", which records it on the plant's rates page. The other is to set `MFG_LABOR_RATE` / `MFG_BURDEN_RATE` in the environment. Claude is also told to say that the quote completes as soon as the rates are set.